In `shared/chain-seams.md`, Anthropic's Small Business plugin describes a "tell" for a mismatched base, the case where a ratio was calculated from a figure that covers more than the channel can reach. The sign is a ratio that comes out an order of magnitude better than the industry could plausibly achieve. When that happens, the guide says the figures that went into the ratio should be checked before the result is reported.